# Launch checklist for a hand-written browser use executor

Go through this list before releasing an application that handles calls from Claude's browser use tool (`browser_toolset_20260801`) itself. The executor is your code that runs each member call, such as `left_click` or `screenshot`, against your browser.

## Images

- [ ] **Every screenshot has the same dimensions.** The toolset has no place to declare a display size, so the returned screenshots are what Claude infers the viewport size from.
- [ ] **Screenshots and zoom images are resized before they are returned.** The API does not shrink toolset images. One that exceeds the model's image size limits is rejected.
- [ ] **Long sessions were tested.** A stricter per-image limit applies once a request holds more than 20 images, and images above it are rejected too.
- [ ] **Coordinates are scaled back.** After shrinking by some factor, multiply incoming coordinates by its inverse before dispatching the action.

## Element references

- [ ] **Each tag such as `ref_2` maps to a real node.** The executor issues these tags and records what each stands for: an accessibility-node ID, a stored selector or an equivalent handle.
- [ ] **Issued numbers stay put until the tab navigates.** Renumbering earlier invalidates references that Claude is still holding, and nothing signals that it happened.

## Batch actions

A batch action is one assistant turn with several member calls.

- [ ] **Calls run sequentially, in the order given.** The response looks like parallel tool use, but concurrent execution is wrong here.
- [ ] **The first failure ends execution.** That call's result has `is_error: true` and your own description of the problem.
- [ ] **Skipped calls are still answered.** Each gets `is_error: true` and this text, character for character: `Not executed: an earlier action in this turn failed.`